**Q: I'm building my first Model Context Protocol (MCP) server in TypeScript. How does a client know what my tool will send back?**

You give the tool an output schema, which tells clients what shape of data to expect from that tool. The MCP weather server tutorial for TypeScript (TypeScript MCP SDK 2.0.0 or higher) writes these schemas with the zod library, using `z.object({...})`. Each `.describe()` call attaches an explanation of a field for whoever reads the schema. This shortened version of the forecast schema shows both:

```typescript
import * as z from "zod/v4";

const forecastOutputSchema = z.object({
  latitude: z.number().describe("Latitude the forecast is for"),
  longitude: z.number().describe("Longitude the forecast is for"),
});
```

The schema then goes in the `outputSchema` field of the config you pass to `server.registerTool()`.